# Worked Example: Hook Recommendations for a TypeScript Repository

Suppose a repository contains `prettier.config.js`, `eslint.config.js`, `tsconfig.json`, `jest.config.js`, a `__tests__/` folder and `pnpm-lock.yaml`. The claude-automation-recommender skill, part of the claude-code-setup plugin in anthropics/claude-plugins-official, has a hook pattern matching each of these. A hook is a command that Claude Code runs automatically on an event such as PostToolUse or PreToolUse.

1. **Formatting.** `prettier.config.js` signals Prettier, as `.prettierrc` or `.prettierrc.json` would. The matching pattern is a PostToolUse hook on Edit/Write that auto-formats.
2. **Linting.** `eslint.config.js` signals ESLint; `.eslintrc` and `.eslintrc.json` are the other markers. The pattern is a PostToolUse hook on Edit/Write that auto-fixes lint errors.
3. **Types.** Because `tsconfig.json` exists, a PostToolUse hook running `tsc --noEmit` applies, to catch type errors. A Python project would get the mypy/pyright counterpart if it had `mypy.ini`, `pyrightconfig.json` or a `pyproject.toml` with mypy.
4. **Tests.** `jest.config.js` shows that Jest is configured, as would `jest` in package.json. The `__tests__/` folder shows that test files exist, and `*.test.ts` or `*.spec.ts` files count too. The pattern is a PostToolUse hook that runs related tests after an edit, for immediate feedback. The pytest version runs pytest on changed files, detecting pytest from `pytest.ini` or `pyproject.toml` with pytest and tests from `tests/` or `test_*.py`.
5. **Lock file.** `pnpm-lock.yaml` calls for a PreToolUse hook that blocks direct edits, since lock files should only change via the package manager. The same protection covers `package-lock.json`, `yarn.lock`, `Cargo.lock`, `poetry.lock` and `Pipfile.lock`.